Yesterday a biologist named Hana approved a helper that Claude wrote for her analysis work in Claude Code. Today she resumes that session and is asked nothing, but when she forks it the approval question comes back.

Her institute uses `forceHotReloadPrompt`, an option of the built-in `sec-default` plugin that asks before mods in a session's dev-mods folder, `dev-mods/<session id>`, load. Only a yes is kept. It is stored in the plugin's `$.store` under the folder; on a cloud session's own machine it goes in a file beside the plugins' stores instead, since it concerns a folder on that disk.

A resume keeps the session's id, so it asks nothing. A fork has an id of its own, and with it a folder no yes covers. Hana's yes also covers later edits and later mods in the approved folder, which load without another question.